Hex, a plugin for Claude that connects to a user's Hex workspace, exposes four tools. Their names are:

```
search_projects
create_thread
get_thread
continue_thread
```

One of the four has projects in its name, and the other three refer to threads. These are the tools listed on the plugin's Claude marketplace page, which describes its purpose as finding Hex projects and answering questions with the Hex agent.